**"Model IDs and versioning" compared with "Model deprecations"**

"Model IDs and versioning" and "Model deprecations" are separate pages of the Claude Platform docs with separate jobs. The first, at https://platform.claude.com/docs/en/about-claude/models/model-ids-and-versions, explains model IDs, aliases and pinned snapshots. The second, at https://platform.claude.com/docs/en/about-claude/model-deprecations, reports each Claude model's lifecycle status and retirement commitments. One page is about how a model is named, while the other is about where it stands in its lifecycle.